To find out how large her prompts are, a developer building a board-game rules assistant sends each rulebook to Claude with a throwaway question, ignores the reply, and reads the input size from the response's `usage` object. Every measurement runs the model just to obtain a number.

The Claude API has `count_tokens` for this purpose. It returns the token count for prompts and files without running inference, meaning the model generates no answer. She can measure her system prompt and each rulebook file this way and retire the throwaway questions.

The counts feed directly into cost estimation. Combined with current per-model rates fetched from Anthropic's Pricing page, they let her state the expected cost of a paid test run before starting it, or estimate a baseline cost per completed task from the code. She can then compare that estimate with any monthly bill she knows.